Beta support for a 1M token context window in Claude Sonnet 4 started on August 12, 2025, on two platforms: the Claude API and Amazon Bedrock. Vertex AI was not named in that first launch. Two weeks later, on August 26, 2025, the 1M token context window became available on Vertex AI as well.